**Omitting `remaining` from `task_budget`**

`remaining` is an optional field of `task_budget`, the advisory token allowance for an agentic loop on the Claude API. A loop that resends the full uncompacted history on every request should leave it out and let the server track the countdown. The Python value below sets only `type` and `total`. Task budgets are in beta (header `task-budgets-2026-03-13`) on supported models such as `claude-opus-5-6`.

```python
output_config = {
    "effort": "high",
    "task_budget": {"type": "tokens", "total": 64000},
}
```